**What does a removed user see next time they open Claude Desktop?**

*After I remove someone from our Enterprise Admin Console organization, can they get back to the regular app? And what about the account block on their device?*

At the next launch, their Claude Desktop is unable to download your Claude Desktop 3P configuration. They have two routes back to standard Claude Desktop: choosing **Return to Claude.ai sign-in**, or clicking **Restart** when a **Restart required** prompt appears.

The account block is a separate matter. If that user's device blocks other accounts, removal from the organization doesn't lift it. The block remains until it ends or until someone removes it.